Preinstalled packages, network access and a secure place to work are what an Anthropic-managed cloud sandbox gives a running agent. The alternative is a self-hosted sandbox, which moves execution onto your own infrastructure and is intended for workloads with compliance or data-residency requirements. Whichever one a developer picks, the decision is recorded in the configuration for where sessions (running agent instances) operate. In the Claude Managed Agents beta, that configuration is the environment.